**Claude Code complains about a full disk. How do I find out which drive it means and what ran out?**

On macOS and Linux, two `df` commands in your shell answer that. Use the directory named in the error message, which is Claude Code's temporary directory. For a message naming `/tmp/claude-501`, run:

```bash
df -h /tmp/claude-501
df -i /tmp/claude-501
```

The `-h` form shows which volume the directory lives on and how full that volume is. The `-i` form reports how many inodes remain free; every file uses one inode regardless of size. A disk quota is a separate limit: if the message mentions your quota, delete your own files on the volume even when it still shows free space.